The `unset` command below prepares a terminal for Docker Compose work on self-hosted Claude Managed Agents, such as redeploying an old release or turning idle cleanup back on:

```bash
unset ANTHROPIC_BASE_URL ANTHROPIC_API_KEY ANTHROPIC_AUTH_TOKEN
```

It removes three variables from the shell. If they stay set, Compose hands their values to your server, and the server uses those values for its model calls. Run it in the same terminal where the Compose commands will run, before any of them.